**Q: The usage report needs `org:admin`, and our operator service account only has `workspace:developer`. What's the intended fix?**

Use a separate credential and leave the service account as it is. The Usage and Cost Analytics API is called with an Admin API credential, for example an Admin API key or an OAuth access token that carries `org:admin`.

The operator service account of a Linked billing app (Claude Platform OAuth, a Beta Service) isn't the right caller here, because its federation rule grants `workspace:developer` by default. Widening that rule is the wrong move: `org:admin` covers the whole Admin API, far more than usage reports. Keep the operator account for status checks and the unlink endpoint, and let the Admin API credential read usage.